A technical treatment of self-improvement loops for agents, meaning cycles in which human feedback is fed back into how an agent works, is available to watch on demand at claude.com. The session pairs Anthropic's Applied AI team with Zach Lloyd, who founded Warp and serves as its CEO. Its title is "How Warp builds self improving agents on Claude".